**Since trial cards in the Clinical Trial Forecast skill are so short, I figured they're meant to be light prose with the statistics left to the longer analysis. Do I have that right?**

The cards are short, but they are supposed to be dense with figures. The skill's `trial_checklist_condense` prompt limits `card_markdown`, the trial card, to 250 words and says it should be "packed with numbers, because cards are what later agents search."

In this skill, separate sub-agents handle each step, and the cards are what the later ones search. The card format calls for values such as N and headline results per arm. The longer `analysis_markdown` document, at up to 2,500 words, carries numbers and citations too, but the card is still expected to contain its own.